**Q: I'm writing up how our C# app handles documents sent to Claude. May I state that uploads with a 24-hour expiry are definitely removed after 24 hours?**

Don't state that on the strength of the expiry setting alone. File expiry in the Claude Files API, set with `ExpiresInSeconds` on `FileUploadParams` in Anthropic's C# SDK, is not a guaranteed-deletion control.

Here is what you can say about `ExpiresInSeconds = 86400`: the file expires 24 hours after the upload, that time can't be changed later, and a message that references the file after it expires fails. Those points describe when the file stops being usable in messages, and they do not amount to a promise of deletion. Before relying on expiry for data handling, read the File expiration topic in Anthropic's Files API documentation.